**`cursor_position`, `zoom` and `left_click` compared by result**

`cursor_position` returns a `BetaComputerCursorPositionResult`, which Claude reads as `X={x},Y={y}`. `zoom`, like `screenshot`, returns a `BetaScreenshotResult` that becomes one image block. `left_click` represents every other tool in the Claude SDK computer toolset (beta, Python and TypeScript): it returns nothing or one line of text. Claude then reads a short confirmation such as `Clicked.`, followed by the returned line in a text block of its own. In this TypeScript driver method, `this.display` is your desktop object.

```typescript
protected override async cursor_position(
  ctx: BetaToolsetCallContext,
  input: BetaComputerCursorPositionInput
): Promise<BetaComputerCursorPositionResult> {
  const { x, y } = await this.display.cursor();
  return { x, y };
}
```